Rerunning a formatter by hand, approving `npm test` over and over, checking project rules only when one remembers, and repeating the same context to Claude are recurring chores in Claude Code. Anthropic's article of December 11, 2025 sorts them into three problem categories: repetitive manual steps, enforcement of project-specific rules, and delivery of dynamic context. Its answer to all three is the hook, a command that fires automatically on a session event, so that rules are checked on every occasion and context arrives without manual work.